**I'm ranking our Enterprise Admin API key scopes by what could go wrong if a key spread too far. What's the actual danger with `write:claude_tag`?**

Code execution. In the Claude Tag API, a beta for Claude Enterprise organizations only, that scope by itself lets a caller add a plugin to a Claude Tag Bundle. A Bundle gives Claude tools in the Slack channels and workspaces it's attached to, and it loads its plugins into Claude's sessions. When a plugin is added, its hooks and MCP servers run in the sessions that use the Bundle.

Whoever holds the key can therefore put code into those sessions, and the recommended safeguard is to limit who holds a key with this scope.